Checking code against project standards before it changes is the job of one hook in Anthropic's standard Claude Code plugin example. Its prompt reads: "Before modifying code, verify it meets our coding standards from the code-standards skill. Check formatting, naming conventions, and documentation. If standards aren't met, suggest improvements." It is configured with `"matcher": "Write|Edit"`, `"type": "prompt"` and `"timeout": 30`. This is the `PreToolUse` hook in `hooks/hooks.json` of the fictional `code-quality` plugin, from plugin-dev in anthropics/claude-plugins-official.